Three Claude Code prompt library entries spell out a measurable or precise goal. "Optimize against a measurable target" gives a starting latency and a limit:

```text
optimize the search query to bring p95 latency from 2s down to under 500ms
```

"Fix a precise visual bug" names the element, the distance and where it happens:

```text
the login button extends 20px beyond the card border on mobile. fix it.
```

"Port code to another language" states what has to stay the same:

```text
port this Python module to Rust, keeping the same public API and test behavior
```